**We run the scheduled Sentry triage agent from anthropics/claude-quickstarts every weekday. How can we find out that its Sentry sign-in has expired before a run breaks?**

Subscribe to the `vault_credential.refresh_failed` event. The quickstart's production notes recommend adding it to the same webhook that you register for `session.status_idled` to deliver the report, so that you hear about a lapsed Sentry OAuth grant before the next morning's run fails. The grant is stored as an `mcp_oauth` credential in a vault, and Anthropic refreshes it with the stored refresh token. A refresh fails when the grant is revoked or the upstream session lapses, and runs that used to work then show `mcp_authentication_failed_error`. The quickstart's fix is to archive the credential and re-run `./agents/setup.sh`.